Lena is building an internal dashboard with one row per Slack workspace that has Claude Tag set up, and she needs to define her table columns before writing the parser.

The Claude API's beta List Slack Workspaces endpoint, `GET /v1/organizations/claude_tag/slack_workspaces`, supplies those rows. Its response has two top-level fields: `data`, an array of `BetaClaudeTagSlackWorkspace` objects, and `next_page`, the cursor for the following page. Each object carries:

- `type`, always `"slack_workspace"`
- `id`, the workspace's identifier
- `created_at` and `updated_at`, both date-time strings
- `settings`, the stored values or, with `include_inherited=true`, those that apply
- `slack`, which holds Slack's own identifier for the workspace
- `sources`, the settings level behind each value

Her parser loops over `data` and reads `next_page` beside it, not inside each workspace.